**Absent `evaluated_permission` on `agent.custom_tool_use`**

`evaluated_permission`, the server's permission decision, is optional on the `agent.custom_tool_use` event that Claude Managed Agents (beta) emits for a custom tool call. It can be missing, for example on events recorded before custom tools carried a permission policy. An absent value is not a decision, and the server may have refused the call. The client runs such a call only once a `session.status_idle` event lists the call's id in `stop_reason.event_ids`. That rule holds even if the idle event takes a long time or never happens.